# How to print the running cost with the TypeScript Claude Agent SDK

This recipe applies to a `query()` call in single message input mode, where the app passes one prompt.

**1. Iterate over the stream and pick out result messages.**

```typescript
import { query } from "@anthropic-ai/claude-agent-sdk";

try {
  for await (const message of query({ prompt: "Summarize this project" })) {
    if (message.type === "result") {
      console.log(`Running total: $${message.total_cost_usd}`);
    }
  }
} catch (error) {
  console.error(`Session ended with an error: ${error}`);
}
```

A message whose `type` is `"result"` is an `SDKResultMessage`. Its `total_cost_usd` estimates the cost of every step the call has taken so far. If the call resumes a session, the earlier spend of that session is included.

**2. Expect the line to print more than once.** One call can yield several results, and each carries the running total of the call. Keep the last nonzero value. The "nonzero" condition matters because the final result of a session crash may have the field zeroed.

**3. Keep the try/catch.** Error results carry `total_cost_usd` just as success results do. A single-shot `query()` yields the error result first and throws afterward, so the `if` branch has already logged the cost by the time `catch` runs. A connection failure or process failure is different: no result message arrives, and the loop prints nothing for it.

**4. Treat the number as approximate.** The SDK calculates it client-side, and it is not authoritative billing data. Don't charge end users or trigger financial decisions from it.